A payables clerk sees a crypto payment to a supplier in the TRES ledger, while the supplier's bill still shows as open in the company's accounting system. He wants the two linked and the payment carried over.

The TRES Finance plugin for Claude Code provides `tres-invoice-bill-matching` for this. The skill matches a TRES ledger transaction to an open invoice or bill (AP/AR, payables and receivables) in the ERP. It picks the payment account from the chart of accounts (COA), and it can align fiat values, a step that is optional. It then syncs the transaction to the connected ERP, which can be Xero, QuickBooks Online or NetSuite. A receivables colleague could use the same skill to match an incoming payment to an open invoice.